**Specification: pre-send checks for a Claude Messages API request builder**

This internal helper inspects a request before it goes out. It looks for a prefill, defined as an `assistant` message in the last position of `messages`. An `assistant` message elsewhere isn't a prefill and triggers no rule.

**Rule 1: model support.** Allow a prefill only for Claude 4.5 and earlier models that aren't retired on the platform in use. All other models return a 400 error for it. Rules 2 through 4 apply to the models that pass.

**Rule 2: trailing whitespace.** Block a prefill whose text ends with whitespace. The API would return a 400 error. `The answer is (` passes, and the same text followed by a space doesn't.

**Rule 3: structured outputs.** Block a prefill that travels with `output_config.format`, the setting that makes a response follow a JSON schema. This pairing also returns a 400 error.

**Rule 4: extended thinking.** Warn when `thinking.type` is `enabled`. The API accepts such a request but treats thinking as off, so no `thinking` block comes back. The helper warns because no error will.

**Logging.** If a whitespace or `output_config.format` rejection still reaches the API, record the error's `message` in full. The status code is 400 either way, and the `message` says which problem caused it.

**Suggested fix text.** When a blocked prefill existed to force one of several labels, recommend ending `messages` with a `user` message and using structured outputs with an `enum` in the schema. The `enum` limits the value to the listed options. The suggestion must mention the exception for capitalization on Claude 5.5 and earlier models.